Three furniture retailers ask the maker of a room-styling app whether they can pay Anthropic themselves for the Claude usage the app generates. One buys prepaid API credits, one gets Claude through Google Cloud's marketplace, and one has only a Claude subscription.

Linked billing, a beta feature of Claude Platform OAuth available on every model, lets a customer's own Claude organization pay for Claude API requests made in your product. Only the first retailer qualifies. The customer's organization must pay Anthropic directly for its API usage, through prepaid credits or invoiced billing. Organizations billed through a cloud marketplace (AWS, Google Cloud, or Azure) can't be billed this way, and neither can organizations that have only a Claude subscription with no Claude API access of their own.

To serve the other two retailers, the developer sends their requests as ones the app pays for, with `bill_to` set to `self` or without `billing_policy`.